An internal auditor knows that some defect reports were filed by hand in the company's document library and never went through the plant's AI tooling. He wants to see which ones the dashboard lacks.

The Claude for Manufacturing plugin allows a check for this on its Quality Register, the live dashboard of NCRs (nonconformance reports) run through the plugin. The condition is that the M365 quality library is readable in that run. When it is, a read-only check may list the NCRs found in the library but missing from the register. They appear as a separate list headed *"In the library, not in this register"*, apart from the register's own rows. Nothing is written to the library. That matches the plugin's wider M365 read-only rule: the dashboards give no skill a write path into SharePoint, Teams or the quality system.